An automation engineer at a publishing house wrote a nightly script that checks a list of connectors, and it logs an error for most of them because the response is `404`.

For the Claude API's Get Connector Request Block endpoint, `GET /v1/organizations/connector_request_blocks/{directory_connector_id}`, a `404` is the normal answer when the connector is not blocked. A Connector Request Block stops members from asking for one directory connector, and an unblocked connector has none to return.

Before recording "not blocked", the script should rule out other causes of the same status. A request missing `anthropic-beta: ce-connectors-2026-09-16` also returns `404`, as does an `organization_id` that the key may not read. The endpoint belongs to the beta Connectors API, offered to Claude Enterprise organizations only, and not to Claude Platform (Claude Console) organizations or those with HIPAA readiness enabled.